The team behind a grant-writing assistant is happy with its main model and doesn't want to migrate it yet, but would like the newest Fable model weighing in on difficult drafts. The app already consults a second model and prints that model's guidance in a debug panel.

The advisor tool (beta) allows a partial upgrade. The executor is the model that runs the request, and the advisor is the model it consults. Every executor model accepts Claude Fable 5.2 as its advisor, so the team can keep the current executor and set only the `model` in the advisor tool definition to `claude-fable-5-2`. Since that edits `tools`, the change belongs in new conversations.

The debug panel needs attention before release. A Claude Fable 5.2 advisor returns its advice encrypted, so code that reads the advice text has to be reviewed against the advisor tool's result variants.